# Decision guide: where to put a tool's schema in the C#, Go and Java tool runners

A tool that Claude can call has a JSON schema listing its parameters. With the beta tool runner, the helper in the Claude SDKs that runs tools and handles the agentic loop, the place where that schema is authored depends on the language.

**If you work in C#,** write the schema directly. `InputSchema` holds a `Properties` dictionary of `JsonElement` values and a `Required` list:

```csharp
InputSchema = new InputSchema
{
    Properties = new Dictionary<string, JsonElement>
    {
        ["a"] = JsonSerializer.SerializeToElement(new { type = "number" }),
    },
    Required = ["a"],
},
```

**If you work in Go,** tag the handler's input struct and let the SDK generate the schema by reflection. A `jsonschema:` tag can hold `required`, `enum=` values and `description=`, and a description may instead sit in its own `jsonschema_description:` tag:

```go
type GetWeatherInput struct {
	Location string `json:"location" jsonschema:"required" jsonschema_description:"The city and state, for example, San Francisco, CA"`
	Unit     string `json:"unit,omitempty" jsonschema:"enum=celsius,enum=fahrenheit,description=Temperature unit"`
}
```

As an illustration of the mapping, a field `A int` tagged `json:"a" jsonschema:"required,description=First number"` comes out as `"a": { "type": "integer", "description": "First number" }` under `input_schema`, with `"a"` added to `required`.

**If you work in Java,** annotate an input class and pair it with a function in a `BetaRunnableTool`. Put `@JsonClassDescription` on the class and `@JsonPropertyDescription` on every public field:

```java
@JsonClassDescription("Add two numbers together")
static class CalculateSum {
    @JsonPropertyDescription("First number")
    public double a;

    @JsonPropertyDescription("Second number")
    public double b;
}
```

The Java SDK derives more than the schema from that class. Input parsing and the tool name (the snake-cased class name) come from it too, and the resulting tool is flagged `strict: true` for strict tool use.